The IAM role mismatch of issues #20-21 in the archived riv2025-long-horizon-coding-agent-demo happened when AWS CDK deployed policies to the wrong IAM role. They went to `AmazonBedrockAgentCoreSDKRuntime-*` instead of `claude-code-agentcore-role`, and the agent's container silently crashed. The fix was to add `AGENTCORE_ROLE_NAME` and `VPC_ID` as Makefile defaults for the `deploy-infra` target.